A firmware developer for a smart-thermostat product copies the address he normally clones from and hands it to an agent session. The request comes back with `invalid_request_error`. His address was the SSH one, and his next instinct is to try an HTTPS address ending in `.git`.

Neither fits. In Claude Managed Agents (beta), the `url` of a `github_repository` resource, the entry that mounts a repository into the session sandbox, accepts one form: `https://github.com/<owner>/<repo>`, over HTTPS and with no `.git` suffix. Any other form, SSH URLs included, is rejected with an `invalid_request_error`.

A valid entry for the `resources` list in Python looks like this:

```python
{
    "type": "github_repository",
    "url": "https://github.com/org/repo",
    "authorization_token": "ghp_your_github_token",
}
```

The field is required. It is spelled `Url` in C# and `URL` in Go. Code that builds the value from a stored clone address should convert it to this form first.